Every Friday, Imani sends a newsletter about artificial intelligence to working journalists. Her recurring problem is spotting which new studies are drawing attention, then tracing where their ideas came from and which conferences and organizations are involved.

One part of the Papers with Code plugin for Claude lines up with that routine. The plugin includes a component called pwc-mcp, which its marketplace listing describes as a set of Papers With Code MCP tools. They cover searching and reading AI/ML papers, discovering recent and trending research, finding related work and paper lineage, and browsing tasks, methods, conferences and organizations.

For Imani, discovering recent and trending research supplies candidates for the week's issue. Reading the papers and finding their lineage gives her background, while browsing conferences and organizations adds context. Because pwc-mcp comes with the plugin, she starts from "Add to Claude" at claude.com/marketplace/plugins/papers-with-code.